**Q: Our deployment template for Claude on Google Cloud hardcodes a single-region endpoint. I assumed upgrading from Claude Sonnet 4.6 to Claude Sonnet 5.6 just means a new model ID. Anything else in that template?**

The endpoint has to change as well. On Claude Models on Google Cloud (Google managed), regional endpoints don't serve Claude Sonnet 5.6, so a template pinned to one region can't reach the model. Point it at a global endpoint or a multi-region endpoint instead.

This change is part of the migration from Claude Sonnet 4.6, and equally from Claude Sonnet 4.5, Claude Sonnet 4 and Claude Haiku 4.5. If other services share the template and run on one of those models, they need the same endpoint change when they move to Claude Sonnet 5.6.